Thirteen tools make up one Claude marketplace plugin for Pine Labs merchants and developers. Setting aside the nine that handle payments data leaves four others: `list_plural_apis`, `get_api_documentation`, `integrate_pinelabs_checkout` and `detect_stack`. The plugin with this tool list, which answers plain-language questions about a merchant account and also helps developers integrate Pine Labs, is Pine Labs Payments Assistant.